Bucketing alone doesn't put a Claude usage report in chronological order: the beta Usage and Cost Analytics API still ranks bucketed rows by a metric across the range. To read the data one period after another, oldest period at the top, a request combines three settings:

```text
time_bucket_width=1h&order_by=time&order=asc
```

The first two create the time series. The third is optional, and leaving it out puts the most recent bucket first. Either way, rows that share a bucket are listed with the largest ahead of the rest.